`docker compose down --remove-orphans` stops the Docker Compose stack of self-hosted Claude Managed Agents, the single-machine development setup made of a server, a PostgreSQL database and sandbox workers. Run it in the terminal reserved for `docker compose` commands:

```bash
docker compose down --remove-orphans
```

The command deletes the stack's containers. The database survives, and so do the volumes that hold each session's files.